A crossword publisher offers two features. The clue polisher asks a smarter model for help once or twice per session, while the grid builder asks many times. The developer plans to start every session without transcript reuse and switch it on after the third request for help.

Both features use the advisor tool on the Claude Messages API (beta, `advisor-tool-2026-03-01`), whose `caching` field caches the advisor model's transcript between calls. At two or fewer advisor calls per conversation, the cache write costs more than the reads save. Roughly three calls breaks even, and more calls improve on that. The grid builder should therefore have `caching` on and the clue polisher should have it off.

The mid-session switch should go. Toggling `caching` causes cache misses, and each toggle edits `tools`, which can make the next request return a 400 error. Choose once per conversation.